A warehouse company's inventory assistant has called Claude from Python for a long time. The team wants to move to a newer edition of Claude's interface, and has been installing every small library update in the hope that one of them makes the switch.

Small updates will not do it. Each request to the Claude API uses an API version, and the Anthropic Python SDK (the `anthropic` package) ties that version to its own major version: requests use the API version that was current when that major version was released. The way to move to a new API version is to upgrade to a new major version of the SDK.

If the target is API version `2026-10-21`, SDK version 2.0.0 is the first to use it. The guide "Migrating to API version 2026-10-21" explains how to upgrade, and `print(anthropic.__version__)` confirms afterward which SDK release is running.